**Q: Can we make Claude Code fail loudly if a developer still has an old Console API key lying around after our Enterprise migration? I don't want to discover it on an invoice.**

Yes. Deploy the managed setting `forceLoginOrgUUID` with your Claude Enterprise organization UUID as its value. Without it, a leftover Console credential quietly takes precedence over the Enterprise login and usage continues billing to the Console organization. With it deployed, Claude Code refuses to start and tells the user that the leftover credential, whether `ANTHROPIC_API_KEY`, `ANTHROPIC_AUTH_TOKEN` or `apiKeyHelper`, must be removed.

The setting also blocks login to any other organization. Deliver it as an endpoint-managed file or MDM policy, and repeat it in server-managed settings if you use those, since the two channels don't merge.